A Claude Code session in GitHub Actions sometimes needs a value such as a database URL that is stored as a GitHub secret. A reference like `${{ secrets.STAGING_DB_URL }}` can be assigned to a custom environment variable, which is then available while the session runs. In the Claude Code Base Action (`anthropics/claude-code-base-action`), such variables are declared in the `env` object of the `settings` input.

```yaml
settings: |
  {
    "env": {
      "DATABASE_URL": "${{ secrets.STAGING_DB_URL }}",
      "LOG_LEVEL": "debug"
    }
  }
```